**Provider review with `autoModeEnabled` set to `false`**

Setting `autoModeEnabled` to `false` doesn't end all provider review in Claude Desktop 19.39161.1 or later on Amazon Bedrock Mantle. Sessions in the Claude tab, including a scheduled task's runs and chats using advanced file analysis, still have shell commands and Claude's sub-agents reviewed, and their requests carry session details such as folder paths and a user name. The main conversation on Claude 3 models, Claude Opus 4 and 4.1, and Claude Sonnet 4 and 4.5 is exempt. No setting in the app disables this behavior, the Manual mode review.